A reader of a data answer from Claude can judge how far to trust it by knowing where it came from. Anthropic therefore has each answer end with five labels. Source says whether it used the semantic layer, a governed table or raw exploration; Confidence gives a tier; Reviewed names the reviewer and round number; Freshness is the max date in the data; and Owner is the owning team. This provenance footer is specified under "Report with provenance" in the warehouse skill skeleton Anthropic published on June 3, 2026.